**Q: Policy limit missing on a device. Does Claude Desktop kill the session?**

It doesn't. When Claude Desktop 5.1231.0 or later finds that the Claude Code managed settings on the device lack a limit from your organization's policy, the session continues. Claude Desktop reports the problem in up to three places:

- **Code session**: a message names the missing limits. Sessions in the Claude tab show no message.
- **Device**: a warning goes to `main.log` in the logs directory and to the diagnostic report.
- **Collector**: a `desktop_local_policy_check_failed` event arrives if you set `otlpEndpoint` and haven't set `otlpDesktopLogLevel` to `off`.

SSH sessions and Code sessions in WSL use separate checks.